**Q: I run HR and I'm not technical. My understanding is that I wouldn't need a developer to get Shapes working with Claude. Have I got that right?**

Yes, that matches what the Shapes listing in the Claude Marketplace says. Its wording on setup is "Connect in minutes, no engineering required." That sentence makes two claims: the connection takes minutes, and it doesn't call for engineering work. The thing being connected is Shapes MCP, which links Claude directly to your live HR data so that you can ask about subjects such as headcount or time off. The Shapes plugin's Marketplace page carries an "Add to Claude" link, which opens in a new tab.